"My colleague has a model I can't find," a bookkeeper named Ines says. She has scrolled through Claude's model menu twice and sees only Haiku and Sonnet, while her colleague works with Opus.

The difference comes from the Claude account plan, which determines both the available models and the height of the usage limit. The Free plan includes Haiku and Sonnet, matching what Ines sees. Paid plans add Opus and more headroom. Access to Fable depends on the plan, and on some plans Fable runs on usage credits. So Ines needs a paid plan to get Opus. If she were on a work account and a model was missing, there would be a second place to check: in a workplace, an admin can also set which models appear in the model menu.